An approval wait in a scheduled run on a self-hosted Claude Managed Agents server can hold a worker for an hour, because the run stops until a person responds. Two precautions help when setting up a scheduled deployment, which runs an agent at set times: give the agent tools that need no approval, and say in the run's first message that nobody is there to answer questions.